Criminal Charge Reality Check is an artifact (interactive tool) that Zealous built for the Claude for Legal gallery, and it covers New York only. Given a criminal charge, it shows defense teams the sentencing range, public data on how those cases usually end, and standard playbooks for release. Immigration Papers Reader, built by Mobile Pathways for the same gallery, turns a client's immigration paperwork into a plain-language first read of key dates and missing documents.